**Bringing your own CA still means scheduling renewal**

Of the three certificate options for a Claude Enterprise MCP tunnel on Docker Compose, only **Your own server certificate** goes without a scheduled renewal job. Installs that use **Setup token** or **Your own CA** need one. Set it to run every day, for example from cron, under an account that has access to Docker, and alert someone when a run fails. The command to put on that schedule is `setup renew-cert`:

```bash
cd /path/to/mcp-tunnel && docker compose run --rm -T setup renew-cert --output=dir:/data --renew-before=720h
```